A link to a public web page, a screenshot, a mock-up, or the shared link of something made in Claude Design can each serve as the starting point for a business's website. Given one of these, the design is brought in or rebuilt for the user's business by Copy Any Design, the plugin that WeInc offers for Claude.